Opposing counsel's production arrived at Grace Adeyemi's desk as a jumble: PDF contracts, Word drafts of change orders, Excel sheets of invoices and a batch of emails. Grace, a legal assistant at a small commercial firm, assumes that she must convert everything into a single format before any review can begin, and she has blocked out an afternoon for it.

That conversion step is unnecessary with Claude. Claude can work with a variety of file types, so discovery files can be uploaded in their native formats, meaning the formats they already have: PDFs, Word files, Excel spreadsheets or emails.

Grace uploads the mixed batch as it is. If other case materials are stored in Gmail or Google Drive, enabling those integrations lets Claude search them too. The attorney then tells Claude what to look for across the record.